An administrator who wants evidence of when people at Anthropic accessed the organization's data should know what the records include. They span everything within the feature's coverage, but on Claude Platform nothing is logged about data kept in customer-owned storage, the kind of storage that Enterprise Frontier Safeguards (EFS, in beta) requires. Recording is enabled workspace by workspace on Claude Platform on AWS. The feature that keeps these records is Access Transparency.